**Options in a custom role's effort level dropdown**

The effort level dropdown under Default model in the Models tab of a Claude Enterprise custom role offers two kinds of choice. "Use Anthropic's recommended default effort" selects Anthropic's recommended effort level for the role's default model, and it updates automatically when recommendations change. The alternative is a specific level from the list. Which levels are available depends on the model, and some models don't support effort level settings at all.